**Q: With Enterprise Frontier Safeguards for Claude, can our internal tooling handle flagged cases? Could we extend the safeguards to our customers?**

Both are possible. Enterprise Frontier Safeguards is the Messages API feature offering Zero Data Retention (ZDR) to eligible organizations that use Claude's most capable models, with your own team reviewing what automated safety monitoring flags. Its Safety Cases API lets your tools list Safety Cases, read their flagged messages and send your team's response.

Extending it falls under Enterprise Frontier Safeguards for customer traffic. Two conditions apply: your company must be approved, and the customers you offer it to must be eligible.